**Starting a watch from a new terminal instead of a background session**

A Claude Code session that is running in the background keeps Claude from beginning a watch, its follow-up work on a pull request. The way around it is a fresh session. From a newly opened terminal, in the checkout where the branch lives, launch Claude Code:

```
claude
```

Enter `/steward` once that session is up. These steps answer the message `this session runs in the background`.